Extra output tokens are a possible price of trimming screenshots when on-demand compaction (in beta) is not an option. Taking an image out of a Claude API computer use history invalidates all thinking blocks already stored after it, and sending them anyway risks a 400 error. The fallback is to remove screenshots in groups and discard the invalidated blocks, after which Claude carries on without the lost reasoning. All of this applies to Claude models with preserved thinking.